**Q: I'm new to the Anthropic C# SDK and came across a Workspace field called `safeguards_storage` with the value `none`. What is that value for, and how long has the SDK supported it?**

The value `none` is for zero data retention. It was added to the Workspace `safeguards_storage` field in version 13.23.0 of the Anthropic C# SDK, released on 2026-12-18, as one of that release's API features. The field belongs to the Workspace, and `none` is one of the values that it can hold. If your C# code works with `safeguards_storage` and should account for `none`, use version 13.23.0 or later, since that is the release in which the SDK added the value.